**A vendor shut off the service behind our `lookup_order` tool while chats were still open. What's the clean way to retire it?**

Leave its definition in `tools`. With preserved thinking on the Claude API (Claude Fable 5.2 and Claude Mythos 5.2, among others), earlier thinking blocks are checked against the tool set that produced them, so deleting an entry is an edit that costs you reasoning or fails the request. Withdraw the tool by announcement instead: append a `role: "system"` message containing a `tool_removal` block, using the beta `mid-conversation-tool-changes-2026-07-01`, and place it after a user message. A call to `lookup_order` may still arrive afterwards. Have your application answer it with an ordinary "not available" error.